Some browser actions are what Anthropic calls "one-way doors," with purchases and financial actions as the named examples. Such steps are meant to be held until the user responds. Anthropic lists this stop among the safeguards it built into Claude in Chrome, its extension that clicks, types and fills forms on web pages.